Creating an MCP tunnel in the Claude Console does not move any traffic by itself. Something in your network has to start up and dial in using the tunnel token. For one host, deploy it with Docker Compose; for a Kubernetes cluster, deploy it with Helm. Either choice works with programmatic access or with manual credential setup. That component is called the tunnel stack, part of MCP tunnels on Claude Platform (research preview).